Writing a runbook for a golf course tee-time assistant, an engineer reaches the line "confirm the bucket was created" and realizes that her colleagues might use either of two tools. She needs to say what a good result looks like in each.

The runbook covers customer-owned storage for Enterprise Frontier Safeguards (EFS), in beta, where an Amazon S3 bucket in the company's account holds a workspace's Sealed Safety Data. The setup file comes from the Claude Console's **Connect storage** dialog, and success reads differently by tool:

| Tool | Sign of success |
| --- | --- |
| CloudFormation | The command prints `Successfully created/updated stack` and the stack's name. |
| Terraform | The apply ends with `Apply complete!` and lists its outputs. |

Terraform's outputs include the bucket's name, its region, and the KMS key's ARN. After either result, the next check she lists is **Test setup** in the dialog.